When a missing detail about a job would materially change the price, and the business owner can find the answer quickly, the instruction to Claude is to put the question to the owner. Both conditions are part of the rule: the effect on price and the owner's quick access to the answer. This is the "Ask" route for handling gaps in discovery information, as defined by the proposal-builder skill in Anthropic's Small Business plugin.